**Claude's pretty intuitive. Do we really need formal training for our Claude Enterprise rollout, or can people just figure it out?**

Getting Claude deployed is a technical milestone, but adoption hinges on people knowing how to use it effectively. A structured training program carries users from initial curiosity to productive, habitual use, and it lightens the support load on your IT team and your champions (the early adopters who drive adoption in their teams).

Begin with All-Staff 101 Sessions. These are 30–60 minute workshops on the basics: navigating the interface, writing effective prompts, and using core features like Projects (conversations organized by topic, client or workflow) and Artifacts (documents, code and more created within conversations). Run them at launch, then repeat them for new hire cohorts.